An organization on Claude Platform on AWS that hasn't already received access from its Anthropic account team must agree to terms for the Enterprise Frontier Safeguards beta. There are two places to do it. Start in the Claude Console at platform.claude.com/settings/programs, the Programs page, and look at the **Enterprise Frontier Safeguards** card. The fallback is the Verification Portal, reached with **Open Verification Portal**, where confirming the program requirements may come first. In either location, the control to click is **Accept terms**.